# How to move a PHP app from the 0.5x releases to version 1.0.0 of the Anthropic PHP SDK

An app that upgrades the Anthropic PHP SDK (anthropics/anthropic-sdk-php) from 0.54.0 to 1.0.0 crosses several changes that affect existing code. Check them in this order.

**1. Review the API version change.** Version 1.0.0, released on 2026-10-21, added support for the new API version 2026-10-21, and this was flagged as a breaking change. Test the app against 1.0.0 before deploying it. That release also gave the call that lists spend limits a `workspace_id` filter and the `usage_tier` scope type.

**2. Decide on tracing.** Native OpenTelemetry tracing arrived in 0.58.0 (2026-10-14). If the app registers a global tracer provider, the SDK creates spans with that provider after the upgrade, and they are exported alongside the app's other traces. Requests also receive trace context headers from the global propagator. To opt out, pass `openTelemetry: false` to the client, or set an environment variable:

```
ANTHROPIC_OPEN_TELEMETRY=false
```

**3. Look at stream handling.** As of 0.60.0 (2026-10-20), the client yields server-sent events even when it does not recognize the event name, so a loop over a stream needs a branch for unexpected names.

**4. Retest Google Cloud calls.** Version 0.60.0 also switched the Google Cloud integration to the v1 endpoints and added the organization endpoint.

**5. Replace a deprecated role field.** Version 0.55.0 (2026-10-06) added `display_name` to role-based access control (RBAC) roles and deprecated `name`, so code that reads `name` should move to `display_name`. A later release, 1.9.0 (2026-11-16), added `source` and error codes to the RBAC Role read endpoints; those two additions need an upgrade past 1.0.0.